**The browser is in Docker on the same machine as my Python script. That still counts as local, right?**

For the Claude SDK browser toolset (beta, Python and TypeScript), it counts as remote. The tool runner and `tool_result` (`toolResult` in TypeScript) both run the toolset inside the process of the code that calls the Claude API. When the browser sits in a container and that code sits outside, the two see different filesystems, even on one machine, so the rules for remote browsers apply.

The split itself is correct, so keep it. The code that calls the API holds your API key and the conversation, which is why it belongs outside the browser's container.